When Anthropic has verified the identity of a developer, plugins from that developer are Verified plugins, and the Claude marketplace shows this in a listing's developer tier field. One listing carrying the Verified tier belongs to a plugin in the Engineering and Code categories that covers pyvar's compute architecture: Pyvar Arch Compute.